Dmitri maintains a Windows bot for a sports club's coaching calls. His code enters the call first and attaches its event handler on the next line, and he is missing events.

The Zoom plugin's Session Join Pattern for the Zoom Video SDK on Windows, in Anthropic's knowledge-work-plugins repository, does these two steps in the opposite order. The event handler is called a delegate: a class derived from `IZoomVideoSDKDelegate`, named `MyDelegate` in the example. It is registered on the SDK object `g_sdk` with `addListener` before `joinSession` is called.

```cpp
// CORRECT
g_sdk->addListener(new MyDelegate());
g_sdk->joinSession(context);

// WRONG - callbacks will be missed
g_sdk->joinSession(context);
g_sdk->addListener(new MyDelegate());  // Too late!
```

In the example's `JoinSession()` function, `g_sdk->addListener(new MyDelegate())` is the first statement, under the comment "Register delegate BEFORE joining". Dmitri's fix is to swap his two lines.